Folder management in a MindMeister workspace is handled by five tools available to an authorized AI assistant. A new folder comes from `mm_folders_create`, `mm_folders_list` lists folders, `mm_folders_rename` changes a name, `mm_folders_move` relocates one and `mm_folders_delete` removes one. All five are provided by the MindMeister MCP server, offered as a plugin in the Claude marketplace.